**`anthropic`, `set_by_server`, `rules_too_large` and other reasons**

These values can follow `off reason=` on the `auto mode server check` line in a Claude Code self-hosted runner's log. For them, and for any reason besides `network_or_provider`, `variable_off` and `betas_off`, test again later and report an issue with the session's ID if the reason repeats. One exception: leave your setup alone when a Claude Tag session shows `anthropic` or `set_by_server` and Anthropic hasn't turned auto mode's server-side review on for those sessions. Self-hosted environments are in public beta on Team and Enterprise plans; runner and session need v2.1.341 or later. The wording can change in any release.